A botanist wants a calm cover image for a garden society newsletter and can't decide among a soft, papery look, something that echoes how plants grow, or strict order with empty space.

The canvas-design skill in Anthropic's anthropics/skills repository has an example philosophy, meaning an aesthetic movement, close to each option. "Analog Meditation" is quiet visual contemplation through texture and breathing room, with paper grain, ink bleeds, vast negative space and a Japanese photobook aesthetic. "Organic Systems" rests on natural clustering and modular growth patterns, expressed through rounded forms and organic arrangements, with text only for key labels. "Geometric Silence" is pure order and restraint, using grid-based precision and dramatic negative space, described as "Swiss formalism meets Brutalist material honesty." The papery look lines up with the first, the growth idea with the second, and the strict order with the third. All three are condensed examples.